**I edited `file_utils.py` in the claude-cookbooks Skills Cookbook. The open notebook will pick up my change when I rerun the cell, right?**

No. In the Skills Cookbook, part of the anthropics/claude-cookbooks repository, `file_utils.py` holds the Files API helper functions, and changes to it are not reflected in a notebook that is already running. The cookbook's guide, `skills/CLAUDE.md`, gives two fixes. You can restart the kernel, or you can reload the module from inside the notebook:

```python
import importlib
importlib.reload(file_utils)
```

Either route makes the running notebook use the edited helpers.